Two engineers at a travel-booking company work with the Claude API. One is writing a scored test suite from scratch for a new itinerary assistant. The other has inherited a suite for the refunds assistant and wants to tune prompts against it. They assume that they need separate quality processes.

One eval health checklist serves both. An eval is a set of cases with a runner that executes them and a grader that scores outputs. For the first engineer, each checklist item is a construction requirement: the runner, grader and case set should satisfy it by default, without waiting for a reviewer to flag a gap. For the second, the same items form a verification pass, completed on the existing eval before anything is built on top of it.